# How the Zoom plugin's Redis pattern manages a Server-to-Server token

The Zoom plugin is a partner-built Claude plugin in Anthropic's knowledge-work-plugins GitHub repository. Its oauth skill includes an example called "S2S OAuth with Redis Caching (Production Pattern)", where S2S stands for Server-to-Server. The example describes itself as a production-ready implementation with Redis token caching and auto-refresh middleware.

A request passes through four layers in order. It enters an Express app, meets a middleware named `tokenCheck` that manages tokens automatically, reaches a Redis cache whose entries expire by TTL (time to live), and ends at the protected Zoom API routes.

The middleware consults the cache before anything else:

```javascript
let token = await redis.get('access_token');
```

Redis returns null for a key that doesn't exist. Only in that case does `tokenCheck` call `getToken()`, which asks Zoom for a new token, and then `setToken`, which stores it:

```javascript
await redis.setex('access_token', expires_in - 10, access_token);
```

Subtracting 10 from `expires_in` makes the Redis key vanish 10 seconds before the Zoom token itself expires. The next request after that finds an empty cache and triggers a fresh token request, which is how the refresh happens.

Whether the token came from Redis or from Zoom, the middleware hands it on the same way:

```javascript
req.headerConfig = {
  headers: {
    Authorization: `Bearer ${token}`
  }
};

next();
```

Route handlers pass `req.headerConfig` straight to the axios HTTP client as the request config.